The import into Claude Desktop on 3P (Claude Desktop on a third-party provider) from Claude Enterprise brings over each user's own chats, projects, and project instructions. The user reviews and accepts the instructions before they take effect. If a project with the same name already exists, the user chooses "Merge into existing" or "Keep separate." Other users' content isn't included, so when people rely on a project that someone else created, its creator should be asked to import it.